**Q: Our wallets have a huge amount of activity. When I ask for rollup suggestions with the TRES Finance plugin, how is the analysis supposed to cope with all that data, and do I get a say in the grouping?**

The tres-rollup-rules skill in the TRES Finance plugin for Claude Code looks for groups of repetitive sub-transactions that can be consolidated into daily or monthly entries, and it sets working rules for that discovery. Under the heading "KEEP CONTEXT SMALL", it tells Claude to use aggregations and never fetch full result sets. Discovery queries are to run in parallel where possible. You do get a say: the skill tells Claude to incorporate your clustering guidance when it chooses the dimensions.